**Deciding too early, in the middle of a hold**

Claude has called `wait`, and the sample Python async tool loop for the Messages API is holding that call unanswered while tests run. New output appears. Judging at this moment whether to skip the progress update would rely on old state: the loop stores a response only once each of its calls has a result, so `last_results`, the record of results in the last message, still reflects the time before that response. Postpone the decision until `add_response` has been called.